**`allowed_domains` and `blocked_domains` for web_search**

`allowed_domains` and `blocked_domains` are optional fields on the web_search tool config in Claude Managed Agents, which is the entry with `name: "web_search"` in the `configs` array of the built-in toolset `agent_toolset_20260401`. The first returns only results whose host is a listed domain or a subdomain of one. The second never returns results from such hosts. A config may carry one field or the other, never both. Creating the agent requires the beta header `managed-agents-2026-04-01`.

```json
{
  "type": "agent_toolset_20260401",
  "configs": [
    {"name": "web_search", "allowed_domains": ["docs.example.com"]}
  ]
}
```